**Worked example: interview preparation by voice**

Priya has a Pro plan and a job interview coming up. Rehearsing interviews and other important conversations is one of the things Claude's voice mode suits well, along with daily planning, learning, thinking out loud, and capturing ideas.

She begins in Claude Mobile by typing a description of the role. Then she taps the sound wave icon to enter voice mode and continue hands-free. Because text and voice share one conversation, her typed description is still part of the context.

She sits in a quiet room, since hands-free mode, in which Claude listens continuously, does best with one voice to detect. In a crowded place she would hold the button in push-to-talk mode instead. She speaks at her ordinary speed with no staged pauses. She has three questions about how to describe her last project, and she asks them one by one. When Claude starts on a topic she doesn't need, she talks over it, and Claude stops to listen.

Midway through, she needs to give Claude an exact URL, so she switches to text, types it, and returns to voice with nothing lost.

Finally she gives Claude a task, which voice mode supports on Pro, Max, Ultra, and Team plans: "Make me a document with the answers we practiced." She keeps rehearsing while Claude works, Claude tells her about the result during the conversation, and she opens the document in the same chat. The task counts toward her usage limits, which she may reach sooner than in a regular voice conversation.